**Q: Debugging a stream from Claude Opus 5.6, I see `thinking` blocks with nothing in them where I expected a status update. Bug?**

Probably not a bug. When a Claude Opus 5.6 progress update runs longer than a sentence or two, it arrives as a progress-update `thinking` block, and those blocks are empty by default. To get text in them, enable the `thinking-display-updates-2026-08-18` beta and send this setting:

```json
{"thinking": {"type": "adaptive", "display": "updates"}}
```

Each progress-update block then contains a summary of its update. You get the summary only, since the model's reasoning stays hidden under this setting. The feature is in beta, so the beta identifier has to accompany the `"display": "updates"` value.